One kind of Anthropic analysis produces results that can be traced to individual accounts, and its purpose is to make the company's safety systems better. Viewing those results is restricted by strict access controls to a small group of authorized staff. The analysis comes from a safety-focused version of Clio, which differs from the version Anthropic runs for research and aggregate usage studies, where no specific person's or customer's behavior is analyzed.